**`Ctrl+O` for reading auto mode denials**

`Ctrl+O` opens the transcript viewer in an interactive Claude Code session. There you can read the text of an auto mode denial that says `gave no verdict`, meaning server-side classifier review produced no usable verdict for the action. The text includes a category in parentheses, such as `(timed out)`, when Claude Code can determine one. If you would rather approve the actions yourself, switch out of auto mode.